Four subsidiaries of a media group each run a subtitle-checking agent, and each already has a different place for secrets: one on AWS, one on Google Cloud, one on Azure, one in its own data center. The consultant writing their setup templates needs to know which line tells the server where to put credentials.

On self-hosted Claude Managed Agents, that line is `type` in the `secret_store` section of the settings file. It selects the secret manager that receives the secrets of new vault credentials:

| `secret_store.type` | Secret manager |
| --- | --- |
| `aws_secrets_manager` | AWS Secrets Manager |
| `gcp_secret_manager` | Google Cloud Secret Manager |
| `azure_key_vault` | Azure Key Vault |
| `hashicorp_vault` | HashiCorp Vault |

Each type comes with its own companion settings, such as `region`, `project`, `vault_url` or `address`, plus a `prefix`. After a change of `type`, the server doesn't find previously written secrets until the old value returns.